Working on a small HTTP wrapper for her agency's admin scripts, Hannah has to decide which request headers to support when she fetches the automation accounts in their Claude organization. She wonders whether any Anthropic-specific header has to be a required argument.

For List Service Accounts (`GET /v1/organizations/service_accounts`) in the Claude API's beta organization API, two such headers are accepted, and both are optional. `anthropic-version` is a string. `anthropic-beta` is an array of AnthropicBeta values. Her wrapper can treat each as an optional argument. This call sets the version header only:

```bash
curl https://api.anthropic.com/v1/organizations/service_accounts \
    -H 'anthropic-version: 2026-10-21' \
    -H "Authorization: Bearer $ORG_ADMIN_TOKEN"
```

Authentication is still required. `$ORG_ADMIN_TOKEN` has to be an OAuth access token with the `org:admin` scope, and Admin API keys are not accepted.